Whenever its Claude agent says something, a C# control panel for a theatre's lighting crew prints the line on the stage manager's monitor. The check that recognizes the agent speaking relied on a named value that the upgraded library has dropped.

With Claude API version `2026-10-21`, a required one-value `Type` is a constant, and code that reads it compares a string. In C# SDK v13 the beta Managed Agents check changes like this:

```csharp
// Before
if (message.Type.Value() == BetaManagedAgentsAgentMessageEventType.AgentMessage) { }

// After
if (message.Type.GetString() == "agent.message") { }
```

Go SDK v2 takes the same approach for responses, where `event.Type` is matched against `"agent.message"`. String comparison does not replace union handling in C#, though. When the panel must work out which variant a union holds, `TryPick*`, `Switch`, and `Match` are unchanged and remain the methods to call.